A physiotherapist opening her own practice signed up for HubSpot yesterday and has entered nothing yet. She asks Claude to log a call with a gym that might refer clients to her.

The `crm-autopilot` skill in Anthropic's small-business plugin treats this as a known trap. A brand-new HubSpot portal, meaning the business's HubSpot account, returns zero contacts and zero deals. Every resolution step, where the skill matches a call to a contact and a deal, then "fails" in a way that reads like a data problem. The risk is that the skill proposes contacts to create and deals to log against, and the owner ends up with a CRM seeded by a logging run instead of by her own setup. The skill tells Claude to check the counts first (its Step 3) and to treat an empty portal as "a setup question, not a resolution problem."